Someone who pays contractors through Wingspan may want Claude to explain why a payment is held up, say what is owed, or describe the contractors themselves. The same person may then want to onboard contractors or record payments in draft form, seeing a preview before any write takes place. The Claude marketplace lists a plugin for these tasks under the name Wingspan, found at claude.com/marketplace/plugins/wingspan.